Gradial, a marketing execution platform, uses Claude for quality assurance, governance and customer onboarding, as described in Anthropic's Claude Opus 4.7 case study. Claude helps perform brand compliance checks, accessibility validation against WCAG 2.2 and content QA against customer-defined rules, and every output is validated before it goes live. During onboarding, Claude processes brand guidelines, design system documentation and component libraries to extract the structured rules that power downstream execution.